To resume a file-analysis job from a few thousand tokens, a summary must say what was asked, how far the work got, what was learned, what is left and what the user prefers. Anthropic's sample output for client-side SDK compaction (Claude API tool runners in TypeScript and Ruby, deprecated in favor of server-side compaction) covers each in Markdown. The request sits under Task Overview, "Analyzed 52 files across 3 subdirectories" under Current State, the YAML configuration finding under Important Discoveries, numbered remaining work under Next Steps, and formatting preferences under Context to Preserve.